The `data/` directory holds a Docker Compose install's credentials for a Claude Enterprise MCP tunnel. Delete it on the departing install only, so that a new install doesn't use the certificate authority (CA) again. If you moved the CA, first check that it's on the new first host. Give the full path to protect other directories with that name:

```bash
sudo rm -r /path/to/mcp-tunnel/data
```

When no install uses the CA, delete any backup of these credentials.